Unified Claude, which joins chat and Claude Cowork, can change an organization's spend, and a Claude Enterprise admin can start by looking at what could shift. Five things to check are how much the organization spends on Claude, how that spend is spread across members, how agentic the work is (Claude running code or working with files), what the spend is going toward, and whether anyone is reaching a spend limit.